# Design note: data flow and ownership for an EDR sensor in Claude Cowork

**Scope.** This note covers an endpoint detection and response (EDR) sensor running inside the local virtual machine (VM) in which Claude Cowork on Claude Desktop executes commands and code. The integration is in beta for Team and Enterprise plans.

**What the sensor observes.** It can see activity and content within the VM. That content can include prompts, files, and Claude's responses.

**Where the data goes.** The sensor connects to the EDR vendor's cloud and reports just as the vendor's sensor does from the rest of the computer. Its telemetry and data can leave the VM outside the Cowork network allowlist, so the allowlist should not be treated as the limit on what the sensor sends.

**Who holds the data.** The vendor receives it. Anthropic neither receives nor controls that data, and the vendor is not handling it on Anthropic's behalf.

**How the software is classified.** Under the organization's agreement with Anthropic, the EDR software is a Third Party Feature and is not part of Anthropic's Services. The organization picks the security vendor and uses the software under its own agreement with that vendor.

**Consequence for the design.** Two separate relationships apply. The agreement with Anthropic defines the sensor as third-party software, while the agreement with the vendor covers the organization's use of it. Questions about what happens to sensor data belong with the vendor, since Anthropic does not have that data.